**Q: Keyboard shortcuts for the `ant` explorer? And how do I launch it on purpose?**

Launch it with `--format explore`:

```bash
ant models list --format explore
```

The explorer is the `ant` CLI's fold-and-search TUI (terminal user interface) for browsing large Claude API responses. Its controls are these:

| Key | Action |
| --- | --- |
| Arrow keys | Expand and collapse nodes |
| `/` | Search |
| `q` | Exit |

You may meet it without asking, because list and retrieve commands open it by default when they are connected to a terminal. The flag simply requests it explicitly.